# How to link a GitHub organization for Claude Tag

This procedure connects a GitHub organization to your Claude organization through the Claude GitHub App, the GitHub identity Claude Tag gives Claude.

**Before you start.** Whoever completes the link needs two roles at once: owner of the GitHub organization, and Owner in the Claude organization. If you lack the GitHub role, go to the **GitHub** section of **Organization settings > Git providers**, click **Not the GitHub owner? Send instructions**, then click **Copy message** in the dialog. That copies a request you can send to a GitHub organization owner.

**Step 1: Open Git providers.** Go to **Organization settings > Git providers** at `claude.ai/admin-settings/source-control`. Claude Code uses this page too, and a single connection covers both products. As long as the Claude GitHub App isn't installed yet, there is a second route from Claude Tag admin settings: under **Claude's access**, open the **Claude's connectors** tab, click **Add**, and select **GitHub**.

**Step 2: Authorize GitHub.** Next to the **GitHub** heading, click **Connect**. Once a GitHub account is connected, the same button is labeled **Add organization**. Finish the GitHub authorization. A table then lists each GitHub account that has the Claude GitHub App installed. Its **Type** is **Organization** or **Personal**, and its **Status** is **Connected** if it's already linked to your Claude organization or **Not linked** if it still needs linking.

**Step 3: Link or install.**
- If your organization's row says **Not linked**, click the **Link** button beside it.
- If your organization has no row, click **Add organization** and complete the install on github.com. You come back to Git providers with the row showing **Connected**.